"AI can assist, human decides" is the middle of three task categories in Claude Academy's course AI Fluency for Small Businesses, listed between "AI can handle" and "Human should handle". It covers tasks where AI can draft, prepare or organize, but a human reviews before anything is sent. The course illustrates it with drafting personalized follow-up emails and summarizing customer feedback.